# What to Record for Each Claude API Call: A Logging Plan in Python

A useful log line for a Claude API call made with the Anthropic Python SDK covers tokens, content and the kind of failure.

**Tokens.** Prompt caching reuses an identical request prefix, and `response.usage` splits input into three counters:

| Field | Counts | Price |
|---|---|---|
| `input_tokens` | uncached tokens | full cost |
| `cache_creation_input_tokens` | tokens written to cache | about 1.25x |
| `cache_read_input_tokens` | tokens served from cache | reduced rate that differs by model |

**Content.** With thinking active, `response.content` mixes block types. A `"thinking"` block keeps its text in `block.thinking` and a `"text"` block keeps it in `block.text`, so the logger checks `block.type` first. Thinking text is empty by default on Fable 5/5.1/5.2, Mythos 5/5.1/5.2, Opus 4.7+ and Sonnet 5+. A log that should hold a summary of the reasoning has to opt in with `"display": "summarized"`.

**Failures.** A network problem raises `anthropic.APIConnectionError` and points to the internet connection. `anthropic.APIStatusError` is a different class, with `e.status_code` and `e.message` to record.

```python
try:
    response = client.messages.create(
        model="claude-opus-5-6",
        max_tokens=16000,
        cache_control={"type": "ephemeral"},
        thinking={"type": "adaptive", "display": "summarized"},
        system=handbook_text,
        messages=[{"role": "user", "content": question}],
    )
except anthropic.APIStatusError as e:
    log.error("status=%s message=%s", e.status_code, e.message)
except anthropic.APIConnectionError:
    log.error("network error, check internet connection")
else:
    u = response.usage
    log.info("full=%s written=%s read=%s", u.input_tokens,
             u.cache_creation_input_tokens, u.cache_read_input_tokens)
    for block in response.content:
        if block.type == "thinking":
            log.debug("thinking: %s", block.thinking)
        elif block.type == "text":
            log.info("answer: %s", block.text)
```